**Exporting a Claude Desktop configuration from the app itself**

To pull a configuration off a device managed by an MDM profile or registry policy, with API key, token, and header values masked, open Claude Desktop's in-app configuration window and choose **Export > JSON config (redacted)**. This needs version 4.23118.0 or later. Masking covers only those settings, which means URLs, arguments, and text fields should be inspected for other secrets before the file is uploaded or shared. On the workstation where the configuration was originally built, the command to use is **Export > JSON config**.